A freelance developer named Tomás is building a small icebreaker game that opens inside a Zoom meeting. The game only needs details about the meeting and its participants. Tomás would rather not set up tokens before his first prototype, and he asks whether he must.

For this data he doesn't have to. The Zoom Apps architecture guide in the Zoom plugin's zoom-apps-sdk skill calls this the contextual data access layer: the frontend calls Zoom Apps SDK APIs, such as `getMeetingContext`, to get meeting, user and participant information. The only auth required is calling `config()`. The SDK, `@zoom/appssdk`, is the bridge between the web frontend and the Zoom client. The guide sketches the calls like this, with the configuration object abbreviated:

```
import zoomSdk from '@zoom/appssdk'
zoomSdk.config({...})
zoomSdk.getMeetingContext()
```

OAuth tokens come into play when he needs the full Zoom REST API through a backend.